**Q: I found a `guardrail.trace` event in the Claude apps gateway audit log, but its `filters` list is empty. Is tracing broken?**

Not necessarily. A single streamed request can produce several `guardrail.trace` events, and one of them can have an empty `filters` list. Take the `request_id` from the event you found and read every event that shares it before drawing a conclusion.

With `guardrail_trace: true` on an Amazon Bedrock upstream (Claude Code v2.1.314 or later on the gateway server), the gateway writes this event when a guardrail filter fired or when the guardrail's action is `INTERVENED`. To locate a particular developer's events in the first place, search by `email` or by `sub`, the developer's user ID. The list is also empty when AWS sends no filter detail.